**Q: How can I tell from Terraform who is able to see a given Anthropic environment?**

Read its `scope`. Each entry that the `anthropic_beta_environments` data source returns in `items` has a `scope` String, which is the visibility scope for that environment. Two values are available. "organization" means the environment is visible to all accounts. "account" means it is visible only to the owning account. The attribute is read-only in this data source, so it reports the visibility and is not something you set there. The data source is part of the Anthropic Terraform provider, `anthropics/anthropic`, which is in public beta.